Writing up a business process as a full standard operating procedure (SOP), with flowcharts and a RACI matrix that marks who is Responsible, Accountable, Consulted and Informed, is a task covered by Anthropic's Operations plugin. The plugin is published in the GitHub repository anthropics/knowledge-work-plugins, and the skill that handles this task is process-doc, found at `operations/skills/process-doc/SKILL.md`.